"Agent Skills" is Anthropic's name for reusable modules, stored on a filesystem, that widen what Claude can do. Inside each Skill are instructions and metadata, and the author may add resources such as scripts and templates, though these are optional. On a supported model such as `claude-opus-5-5`, Claude applies a Skill automatically when it is relevant to the request.